`basket_id` is the example identifier in SEP-2567, the Model Context Protocol (MCP) proposal created on 2026-03-11 that replaces sessions with explicit state handles. It gives a cart a name that can travel. Session state has no such name, so nothing outside the originating session can address it, and a cart made in one chat cannot be seen from another. An explicit `basket_id` can be passed into a new conversation to resume work, handed to a different agent, or given to a colleague to share the state.